**I assumed a matter's history file in privacy-legal starts blank and I add new events at the bottom. Is that how it works?**

Both parts are mistaken. In the matter-workspace skill of the privacy-legal plugin, from Anthropic's claude-for-legal repository, each matter's `history.md` is an append-only event log with the most recent entry at the top. It is also seeded with a dated opening entry when the matter is created:

```markdown
## [YYYY-MM-DD] — Matter opened

Intake completed. Slug: `[slug]`. Status: active.
```

The entry notes that intake is completed, gives the slug that identifies the matter, and records active status. It can also hold any initial context worth preserving beyond `matter.md`, the matter's summary file. The template's example is "Opened in response to inbound MSA draft from [counterparty]."